# Where Claude Code gets its skills, agents and plugins under managed settings

Managed settings are the Claude Code policy owned by a platform or IT admin, which individual engineers cannot switch off. Four of its keys decide where skills, agents and plugins may come from, and each covers a different route onto the machine.

```json
{
  "disableSideloadFlags": true,
  "strictPluginOnlyCustomization": ["skills", "agents"],
  "strictKnownMarketplaces": [
    { "source": "github", "repo": "example-corp/approved-plugins" }
  ],
  "syncClaudeAiPlugins": false
}
```

The first route is installation from a marketplace. `strictKnownMarketplaces` is an allowlist that determines which plugins can be installed, and it does not register anything. An organization that wants a plugin on every machine adds two more keys to the managed file: `extraKnownMarketplaces` registers the marketplace on each machine, and `enabledPlugins` names the plugins to install and enable from it. The same pair keeps the plugin's hooks running when `allowManagedHooksOnly` is set, since that key stops hooks in user, project and local settings.

A second route is the startup flag. With `disableSideloadFlags`, Claude Code rejects at startup any flag that would sideload a plugin, an agent or an MCP config for one run.

Files on disk form the third route, and neither the marketplace allowlist nor the sideload block reaches them. `strictPluginOnlyCustomization` does: it blocks skills and agents stored in a home directory or in a repository's `.claude/` folder. Bundled skills and built-in agents continue to load, as do skills and agents from the managed policy directory and from plugins. Skills-directory plugins are the exception among plugins and are not loaded this way.

The engineer's claude.ai account is the fourth route. When `syncClaudeAiPlugins` is `false`, Claude Code neither downloads nor loads the plugins enabled for that account.